**Q: My authorization server wants a redirect URI for the MCP Inspector. What do I enter, and can I point it at my staging domain instead?**

The MCP Inspector, a tool for testing Model Context Protocol (MCP) servers, uses this OAuth redirect URI by default:

```
http://127.0.0.1:6276/oauth/callback
```

You can change it with the `--callback-url` flag, but a staging domain won't work, because the new value must be a loopback address. Whichever URI you use has to be known to the authorization server. List it in `redirect_uris` of the client metadata document that you pass with `--client-metadata-url`, or register it for your client if the client is pre-registered.